Long or oddly punctuated argument keys can block an MCP tool from being declared as a custom tool on a Claude Managed Agents (beta) agent. A key of 70 characters is too long, since the maximum is 64. A key such as `price$` or `start:time` contains a character outside the permitted set of letters, digits, underscores, dots, and hyphens. `start.time` is fine. This is the rule for property names in `input_schema`, and it differs from the rule for the tool's own `name`, which allows 128 characters but no dots.